Getting from an empty Ruby file to Claude's printed answer, with tool calls executed along the way, takes four steps: load the SDK, build a client, start the automatic loop with tool instances, and print text blocks from each message. In the Claude API's Ruby SDK the loop is the beta tool runner, started by `client.beta.messages.tool_runner` and consumed with `each_message`. The check against `Anthropic::Beta::BetaTextBlock` limits output to text.

```ruby
require "anthropic"

class CalculateSumInput < Anthropic::BaseModel
  required :a, Integer, doc: "First number"
  required :b, Integer, doc: "Second number"
end

class CalculateSum < Anthropic::BaseTool
  doc "Add two numbers together"
  input_schema CalculateSumInput

  def call(input)
    (input.a + input.b).to_s
  end
end

client = Anthropic::Client.new

runner = client.beta.messages.tool_runner(
  model: Anthropic::Model::CLAUDE_OPUS_5_6,
  max_tokens: 1024,
  tools: [CalculateSum.new],
  messages: [{role: "user", content: "What's 48 + 19?"}]
)

runner.each_message do |message|
  message.content.each do |block|
    puts block.text if block.is_a?(Anthropic::Beta::BetaTextBlock)
  end
end
```